**I maintain a Claude Code plugin. My server path is `./sub/../x.json`, which never leaves the plugin folder, so surely the `path not read` error is a false alarm?**

It isn't. For an MCP or LSP server file, Claude Code rejects a `..` part even when the path ends up inside the plugin, so `./sub/../x.json` is not read and the servers it defines don't load.

To fix it, keep the server file inside the plugin directory, then name it in the plugin's manifest or its marketplace entry with a path that begins with `./` and contains no `..` anywhere. For example:

```text
./servers/x.json
```

Absolute paths trigger the same message, so stick to this relative form.